**Recipe 02: The Observability Agent**

"The Observability Agent" is recipe 02 of the Claude Agent SDK recipes in Anthropic's claude-cookbooks repository, with companion code in `observability_agent/`. It connects an agent to external systems through the Model Context Protocol (MCP) so that the agent takes an active part in DevOps workflows. Two servers are used: the Git MCP Server, with 13+ tools for repository analysis and version control, and the GitHub MCP Server, with 100+ tools for GitHub platform integration.